**A shell command for reading workspace rate limits through AWS**

Reading a workspace's rate limits from a shell on Claude Platform on AWS takes six variables in the example request: `AWS_REGION`, `WORKSPACE_ID`, `AWS_ACCESS_KEY_ID`, `AWS_SECRET_ACCESS_KEY`, `AWS_SESSION_TOKEN` and `ANTHROPIC_AWS_WORKSPACE_ID`. The region is used twice, once in the hostname and once in the signing string.

```bash
curl https://aws-external-anthropic.$AWS_REGION.api.aws/v1/organizations/workspaces/$WORKSPACE_ID/rate_limits \
    -H 'anthropic-version: 2026-10-21' \
    --aws-sigv4 "aws:amz:$AWS_REGION:aws-external-anthropic" \
    --user "$AWS_ACCESS_KEY_ID:$AWS_SECRET_ACCESS_KEY" \
    -H "x-amz-security-token: $AWS_SESSION_TOKEN" \
    -H "anthropic-workspace-id: $ANTHROPIC_AWS_WORKSPACE_ID"
```

No Anthropic API key appears in the command. The operation it invokes is the Claude API's beta List Workspace Rate Limits endpoint.